An open-source maintainer clones a stranger's fork to look over a large contribution. She opens Claude Code in the new folder and wants a review, but she has not decided yet whether she trusts the contents. She has been using the `claude ultrareview` command from her shell because she knew it checked trust first, and avoiding the slash command inside a session.

Since Claude Code 2.1.314 (October 30, 2026), that detour is unnecessary. The release changed `/ultrareview` to check workspace trust, meaning whether the folder has been trusted, before it runs git. This matched what `claude ultrareview` does, so both entry points make the check ahead of any git command.

She runs `claude --version` to confirm 2.1.314 or later, and can then type `/ultrareview` in the session knowing that the trust check comes before git.